Parallel configuration is the opening step of a zero-downtime switch from a static Claude API key to Workload Identity Federation, which uses short-lived tokens from your identity provider. Set up federation, confirm that the federation rule matches the workload's token, and do not remove `ANTHROPIC_API_KEY` yet. Running `ant auth status` inside the workload at this stage still names the API key as the winner, since the Anthropic SDK ranks it above the federation tiers.